The IT administrator at a mid-sized publisher keeps receiving tickets from editors who want Claude in Word. Walking each person through an individual install is slow, and she would like to roll it out to the editorial group first.

Organization admins can deploy Claude for Word, the add-in for Pro, Max, Team, and Enterprise plans, centrally through the Microsoft 365 Admin Center at admin.microsoft.com. She starts in Settings, Org Settings, User owned apps and services, and turns on "Let users access the Office Store". Next she goes to Settings, Integrated apps, Add-ins, and searches Microsoft AppSource for "Claude for Microsoft 365". Finally she assigns the add-in. The choices are the whole organization or specific users or groups, so she picks the editorial group.